**Questions and answers: outside guidance that Anthropic points defenders to**

*Which standards should a move to post-quantum cryptography (PQC) follow?*
According to "Seven security projects for defenders to start now," dated December 18, 2026, the US government had urged organizations earlier that month to move to NIST's post-quantum standards as soon as possible. Anthropic joined others in the industry in strongly supporting that guidance.

*What did Anthropic plan for its own systems?*
Its joint statement with OpenAI included a plan to move Anthropic's own migration up to the first half of 2027, with critical systems finishing earlier.

*How should a security team begin on PQC?*
Name an owner for the migration and start an inventory that covers both key exchange and signatures. The NSA's guidance is written for National Security Systems, but the post calls it a good starting point for any security team.

*What material helps in rehearsing incident response?*
Author Michael Moore, Anthropic's Cybersecurity Lead, names NIST SP 800-61 Rev. 3 and CISA's tabletop packages as good places to start.

*What should that rehearsal look like?*
Anthropic suggests a tabletop exercise in which five incidents occur in the same week. The executives who would make the hard calls should attend, along with legal and communications. One added scenario should assume that the identity provider or a key supplier has been compromised.

*Which outside inputs help decide what to patch first?*
Moore recommends inputs like EPSS and SSVC, used to prioritize by exploitation and reachability in the team's own environment, instead of relying on CVSS score alone.